**Forum thread: "Prompt cache stopped matching after I added a task budget"**

**Question.** My Python agent uses `claude-sonnet-5-6` on the Messages API with the `task-budgets-2026-03-13` beta header. It resends the whole conversation each time. To keep the budget accurate I build this before every request, and now my cached prefixes miss:

```python
output_config = {
    "task_budget": {
        "type": "tokens",
        "total": 100000,
        "remaining": 100000 - spent_so_far,  # grows every request
    },
}
```

**Accepted answer.** Delete the `remaining` line. A task budget, the advisory token allowance for the agentic loop, is rendered into the prompt. Sending a fresh `remaining` on each follow-up invalidates every cache prefix that contains the old value. Choose the budget at the initial request, leave it unchanged, and the server keeps the countdown for you. The field is meant for clients that compact or rewrite history, and they update it only when they replace messages.

**Follow-up.** If the server shows Claude a shrinking number anyway, how does that relate to the cache?

**Reply.** The countdown marker is inserted on the server side for each request, so the marker itself does not match across requests. You don't write or send it. What you control is the `task_budget` value in your payload, and keeping that stable is how you preserve caching.

**Follow-up.** So the budget can never change?

**Reply.** It can. When a user asks for additional work partway through, put a new `task_budget` in the top-level `output_config` of the next request. Expect that request not to match cache entries made under the previous value. An occasional deliberate change costs you those matches at that point, whereas your code was changing the value on every request.